MCP (Model Context Protocol) tool calls are only partly reflected in a shared Claude chat. When a chat that uses MCP integrations is shared, the raw data retrieved from MCP tool calls remains hidden in the snapshot, and the underlying tool call data stays private. Viewers of the snapshot do see the conversation and the final chat output, including whatever Claude wrote there.